# Decision guide: is this refusal intended in Claude Code 2.1.329?

Claude Code 2.1.329 (November 19, 2026) introduced several deliberate stops. Match the symptom to a row before treating it as a fault.

| What stopped | Condition | Rule in 2.1.329 |
|---|---|---|
| A file read from a Code Mode script | The line range is over 256 MiB | Refused, because the read could use gigabytes of memory |
| `/code-review <pr number> --fix`, or `/code-review` with a pull request URL | `gh pr diff` was refused or failed | The command stops without reviewing |
| A git command that discards changes | Auto mode, working tree not yet checked | It may be blocked until the check is done |
| An action or app in computer use | macOS | Newer safety rules refuse some actions and give some apps less access |
| An app launch in computer use | macOS, unfinished after 30 seconds | Claude Code gives up on the launch |
| Self-hosted runner start-up | `--repository-folder` names a folder in the base folder, with `--capacity` above 1 | Start-up stops |
| A self-hosted runner session | It is for another repository and overlaps such a folder | The session is refused |

Several of these stops came with a relaxation. Code Mode, in which scripts make tool calls, began running scripts that declare their own `log`, `preview` or `sleep`, which it used to refuse. Auto mode, a permission mode, began running `git status` less often, so most requests in large repositories wait less. At `--capacity 1`, `--repository-folder` began taking most folders in the base folder. `/code-review` with no target began, on most models, to cover the whole branch against the default branch.